Before absorbing her invoicing helper into the main agent, Lucía, an engineer on an accounting product, wonders whether her test set even exercises the jobs where that helper works together with others.

The fold step of Anthropic's single-agent-loop-kit (`skill/steps/03-fold.md`) checks this before anything changes. A fold moves a subagent's knowledge and API calls into the main agent, and the step first runs a coverage script:

```bash
python3 <skill folder>/scripts/chain_coverage.py <traces file> .claude/hillclimb/<flow> baseline --exclude <router> --agent <name>
```

Lucía runs it for the subagent she is folding and again for any subagent that shares a tool with it. The script lists chains, meaning work that passes through several agents. Every chain it lists needs a baseline task in the eval that runs the whole chain and grades its end, as the kit's step 1 describes.